A developer building a red-and-green scoreboard for a manufacturer's IT team colors a row red whenever its result text contains "failed". Directory sync turns red although it counts as passed.

Each `controls[]` entry from the Compliance API's Security posture results endpoint has nine fields: `id`, `display_name`, `section`, `setting_name`, `status`, `rating`, `current_value`, `desired_state` and `attestation`. Two of them describe the outcome. `rating` is the result, and `status` is the reason for it, with the rating following from the status:

```json
"id": "directory_sync_enabled",
"status": "failed_check_accepted_risk",
"rating": "passed",
"current_value": "Off",
"desired_state": "On"
```

Here the automatic check fails, but an accepted risk is in effect, so the rating is `passed`. The scoreboard should choose its color from `rating` and show `status` as the explanation beside it.